Enterprise Admin API keys are what programs use to manage a Claude Enterprise organization, the kind administered at `claude.ai`. Such a key reaches only what its scopes allow. Claude Console organizations, administered at `platform.claude.com`, use different credentials: a Console Admin API key or a token with the `org:admin` scope, either of which reaches the whole organization.